**Standing up the modeling agent from a terminal**

A DevOps engineer receives a ticket: get the firm's financial-modeling agent running. She has cloned Anthropic's anthropics/financial-services repository and needs to know which settings to supply.

The Model Builder managed-agent template needs three environment variables: `ANTHROPIC_API_KEY`, `CAPIQ_MCP_URL` and `DALOOPA_MCP_URL`. The last two are MCP URLs named for CapIQ and Daloopa, the read-only connectors of the template's `data-puller` worker. From `managed-agent-cookbooks/model-builder`, she runs:

```bash
export ANTHROPIC_API_KEY=sk-ant-...
export CAPIQ_MCP_URL=... DALOOPA_MCP_URL=...
../../scripts/deploy-managed-agent.sh model-builder
```

The script path is relative, climbing two levels from the template's directory, which is why she starts there. The argument `model-builder` is the template's slug. The script uploads skills, creates the leaf workers, and calls `POST /v1/agents` with the resolved config.